# A Custom UI Meeting from Connect to Teardown (Zoom Meeting SDK for Windows)

In Custom UI mode, the Zoom Meeting SDK for Windows renders video into a window that the app supplies and shows no meeting UI of its own. The partner-built Zoom plugin in the anthropics/knowledge-work-plugins repository gives an order for building and dismantling the objects involved.

**While the meeting connects**

1. `CreateCustomizedUIMgr(&pMgr)`, a global function, creates the manager.
2. `pMgr->SetEvent(&listener)` registers for destroy notifications.
3. `pMgr->CreateVideoContainer(&pContainer, hParentWnd, rc)` creates the rendering surface.
4. `pContainer->SetEvent(&containerListener)` registers for layout and render events.
5. `pContainer->Show()` and `SetBkColor()` configure appearance.
6. `pContainer->CreateVideoElement(&pElement, type)` creates the render slots.

**Before anyone shares a screen**

Screen shares appear in the share render, a separate SDK child window. The app creates it with `pMgr->CreateShareRender(&pShareRender, hParentWnd, rc)`, attaches a listener through `SetEvent`, and calls `Hide()` so that it stays out of view until someone shares.

**When the meeting ends**

1. `pContainer->DestroyAllVideoElement()` removes every render slot.
2. `pMgr->DestroyVideoContainer(pContainer)` destroys the rendering surface.
3. `pMgr->DestroyShareRender(pShareRender)` destroys the share render, if one was created.
4. `DestroyCustomizedUIMgr(pMgr)` performs the global cleanup.

**When the SDK acts on its own**

The app is not the only party that can tear these objects down. The SDK may destroy containers itself, and the end of a meeting is one such occasion. For that reason the `ICustomizedUIMgrEvent` interface includes two callbacks, `onVideoContainerDestroyed` and `onShareRenderDestroyed`, which let the app null out its pointers to the destroyed objects.